A junior analyst at a small investment club has started using Claude and wants a ready-made set of portfolio calculations instead of writing each formula from scratch. Browsing the Claude marketplace, she wonders whether a finance add-on of this kind exists.

One that fits is Pyvar Portfolio Analytics, a plugin in the Claude marketplace that offers 50 portfolio-analytics functions. Its listing places it under two categories, Finance and Finances, so those are the categories she would look under. The headline description of the plugin reads "50 functions: Markowitz/BL/risk-parity, Sharpe/Sortino, Brinson, FF5, PCA, HMM, ESG". To use it, she selects the "Add to Claude" button on the plugin's page, which opens in a new tab.